# Design note: how much weight Inference hooks fields can bear

**Context.** Our AI security server returns allow or deny verdicts for Inference hooks, a Claude Enterprise feature. This note covers descriptive fields in tool call frames (requests listing Claude's tool calls) and file frames (requests about uploads, sent under the beta file checks when **Check files** is on).

**Tool categories.** Each `tool_use` block has a `tool_info.type`. A `"platform"` tool is run by the Claude API during the request. An `"application"` tool is run by Anthropic within the application that made the request. A `"third_party"` tool sits on a server known to Anthropic, a connector or MCP server for instance, with no implication of vetting. Everything else is `"client"`, usually run by the calling application. Different tools can share a category or a `tool_name`, so neither alone justifies an allow. To confirm a server's address, we require `tool_info.origin` together with `verified_origin: true`.

**Rule shape.** Deny conditions are joined with "or". Had we required both a name and a type to match, one changed or missing value would let the call pass.

**File metadata.** Three fields of the `file` object have limits:

- `file_name` is the caller's name for the file or a replacement set by the upload route. Truncation of a long name usually spares the extension, so no rule depends on the characters just before it.
- `media_type` is detected from the bytes when that is possible and is otherwise the caller's claim. When neither yields a type, the value is `application/octet-stream`, which needs its own branch.
- `size_bytes` is an integer that the caller may have reported, or `null` if Anthropic lacks the size when sending. Comparisons check for `null` first.